# Interview question: a long agent run with nothing on screen

**Question.** An agent on Claude Fable 5.2 makes many tool calls while its chat window, which prints only text blocks, stays blank. How would you give users a running status without showing reasoning?

**A strong answer covers four points.**

*The product.* The candidate asks which API is in use. On the Messages API, the fix is progress updates, the short notes that Claude writes between tool calls. Each one arrives as its own thinking block, empty by default, and setting `thinking.display` to `"updates"` with the beta `thinking-display-updates-2026-08-18` fills it in. On Managed Agents that route is closed, because an agent has no `thinking` field; session events are the way to follow progress there.

*The history.* A weaker candidate stores the displayed string and throws the block away. The string is a summary. Claude Fable 5.2 gets its full note back from the block itself on the following request, so the whole response is added to `messages`, like any response with thinking blocks.

*The frequency.* Asked how to get more notes, the candidate starts with the system prompt and spells out when updates are wanted, such as ahead of the first tool call and at the finish. The fallback for a turn that remains quiet is to count silent tool-calling steps and send a turn-scoped system message requesting an update.

*The timing.* The interviewer then describes a stream that stops for several seconds and resumes with an update. The candidate should recognize this pause as normal and should not treat it as a fault to fix.